**A 404 doesn't prove that a review notice is missing**

Suppose you request an `rvn_...` ID from the Claude API and receive a 404. You can't conclude that the review notice, a message from Anthropic to an organization, doesn't exist. When the API key in use can't list a notice, the response is identical to the one for a nonexistent notice. Code that handles the error should allow for both causes. This is how the beta Compliance endpoint Get Review Notice, `GET /v1/compliance/review/notices/{notice_id}`, behaves.